**Q: My logs show a session error called `compaction_limit_reached_error`, and I can't find it in our installed Anthropic Python SDK. Where does it come from?**

It is one of two session error types that version 2.4.0 of the Anthropic Python SDK added on 2026-11-02. The pair is `tool_use_limit_reached_error` and `compaction_limit_reached_error`. An installation older than 2.4.0 predates both, which would explain why your search of the package came up empty. Upgrade to 2.4.0 or later to get the types, and when you update the code that branches on session error types, add a case for each of the two names, spelled exactly as shown.